**Q: We run part of our business on a tool that isn't among the connectors close-month names. Are we stuck, or can Claude wire it in somehow?**

You aren't stuck. The close-month skill in Anthropic's Small Business plugin describes its named connectors as "the tested paths, not a wall." When an owner wants the month-end flow to use a tool that is either not connected or not listed, Claude is instructed to offer another skill, `build-connector`. That skill looks in the connector directory first. If the tool isn't available there, it makes the connection through Zapier. It never hand-builds an integration against a raw API.